`page`, `next_page`, and `has_more` control paging in a Usage and Cost Analytics API cost report by claude.ai project and project tag, a beta feature for Claude Enterprise. With cURL, you fetch each page yourself: send the same request again with `page` set to the response's `next_page` value, and continue until `has_more` is `false`. The SDK and the `ant` CLI request every page for you.